**Which folders does a plugin skill actually need? Do I have to create all of them?**

Not always. The skill-development skill in Anthropic's plugin-dev toolkit for Claude Code describes three layouts. A minimal skill contains only SKILL.md and suits simple knowledge with no complex resources. A standard skill adds references/ and examples/. This is the recommended layout, good for most plugin skills with detailed documentation:

```
skill-name/
├── SKILL.md
├── references/
│   └── detailed-guide.md
└── examples/
    └── working-example.sh
```

A complete skill also adds scripts/, holding a file such as `validate.sh`, and fits complex domains with validation utilities.